**The `aud` claim and a rule's `audience`**

`aud` is the audience claim in the JWT that a workload presents to Workload Identity Federation on Claude Platform. It must contain the `audience` value configured on the federation rule, the rule that decides whether the token's claims are accepted, and the match has to be exact. If `aud` is an array, the check passes when one of its elements equals the rule's value exactly.